**Connecting Go files to a language server from a plugin**

For a Claude Code plugin to route `.go` files to the `gopls` language server, it has to state which binary to run, what arguments to pass, and which extensions the server handles. Those go in `command`, `args`, and `extensionToLanguage`. The last of these needs one or more extensions, each written with its leading dot. The server name sits at the very top level, unwrapped:

```json
{"gopls": {"command": "gopls", "args": ["serve"], "extensionToLanguage": {".go": "go"}}}
```

Save this as `.lsp.json` in the plugin root.